When a member of a Claude Enterprise organization asks for more usage, that request goes to an administrator for review. The same administrators can buy the credits involved and keep track of them. These purchasable, trackable credits are called usage credits, and they belong to the billing and usage side of Claude Enterprise alongside invoicing, payment options, and usage limits.